"How this looked then" and "how it looks now" are different questions, and an advisor choosing the basis for portfolio analytics is picking between them. The first is answered by a saved portfolio, which captures a single point in time; the second is answered by the household's current holdings. Claude states this contrast briefly ahead of the available choices, as instructed by `/pre-meeting`, the client review prep skill in Anthropic's Claude for Financial Advisors plugin.